To let an agent call Stripe, Airtable, a founder's own backend or any other API or CLI that uses an API key, the key is stored as a Vault `environment_variable` credential in Claude Managed Agents, and hosts are allowlisted on the credential. Reaching a login-protected SaaS product that offers a remote MCP server, with Slack, Linear, Notion and GitHub as examples, takes a different setup: `mcp_servers` gets an entry, the agent gets an `mcp_toolset`, and the Vault holds an `mcp_oauth` or `static_bearer` credential. Both mappings come from the founder interview guide of the launch-your-agent skill in anthropics/launch-your-agent.